A rejected request to the Claude API from sandbox code is not always a networking mistake. In a Claude Managed Agents (beta) environment with `limited` networking, the API turns away some calls based on their action and on the organization that owns the key, and before December 14, 2026 it turns away fewer. Reaching the API at all requires that `allowed_hosts` permit `api.anthropic.com`. Whatever the environment, the agent should hold no Claude API key or access token, and a vault is no exception.